Unused time on a Claude Pro plan is not lost when the subscriber switches to Max partway through a cycle. That remaining time becomes a prorated credit, which is subtracted from the charge for a full billing cycle of Claude Max, and the new cycle begins on the upgrade date. People who subscribed through Google Play won't see this reduced charge, since their upgrades are handled another way.